Noor supports a team split between Macs and Windows laptops running WSL. Colleagues keep asking her which external-disk folders make Claude Code stop a delete.

The feature is Claude Code's mounted drive prompt, on macOS, Linux, and WSL. It applies when a listed path shape is the target of a recursive `rm` or a `/*` removal. Each placeholder stands for exactly one path segment.

- Under `/Volumes`: `/Volumes/<drive>` and `/Volumes/<drive>/<name>`, such as `/Volumes/USB/build`.
- Under `/System/Volumes`: `/System/Volumes`, `/System/Volumes/<volume>`, and `/System/Volumes/<volume>/<name>`, such as `/System/Volumes/Data`.
- Under `/mnt`: `/mnt/<name>`, such as `/mnt/data`, and `/mnt/<letter>/<name>` under a one-letter mount like WSL's `/mnt/c`, such as `/mnt/c/Users`.

Shapes under `/media` and `/run/media` are covered too. An allow rule for `rm` doesn't skip the check, and the result is a prompt or a denial depending on the permission mode.